A DevOps engineer hosts Claude Code sessions on his own machines. After an update, commits made by his setup scripts are unsigned, and the repository's large-file hook no longer fires on push.

Both symptoms match changes to the self-hosted runner in Claude Code 2.1.283 (September 25, 2026). The git used by the runner's lifecycle hooks was changed in three ways. It skips a repository's Git LFS `pre-push` hook, it ignores a writable system `core.hooksPath`, and it does not sign commits without `--configure-git`. Since he needs signed commits, he has to use `--configure-git`.

The release also changed `GIT_SSL_CAINFO` and `GIT_SSL_NO_VERIFY` under Anthropic-managed git. The runner's own git always verifies Anthropic's git route, and warning lines say what applies where. He reads those lines before adjusting either variable.